**Now and then a Claude fast mode call pauses briefly and then succeeds, and my code never sees an exception. What's happening?**

One likely cause is the SDK retrying for you. When a request with `speed: "fast"` hits a `429` rate limit error, the Anthropic SDKs retry it automatically, up to two times by default. Before each retry, the SDK waits for the delay given in the `retry-after` response header.

The wait is typically short because fast mode rate limits use continuous token replenishment, and requests succeed once capacity is available. The number of retries is configurable; in the Python SDK the setting is `max_retries`. Setting it to `0` skips automatic retries so the rate limit error reaches your code immediately, though it also disables retries for other transient errors.